Before approving any new add-on, Ingrid, an IT lead at a maintenance contractor, writes down what it contains and which address it talks to. The dispatch team has asked for a way to use their Techpool account in Claude, so she needs that inventory for the Techpool plugin in the Claude marketplace.

Her list has two entries. The first is a connector called Techpool, which connects to this host:

```
mcp.techpool.tech
```

The second is a skill whose name is written in lowercase, `techpool`. Its stated purpose is working in a company's Techpool account, which holds field service operations, through the Techpool MCP server. The names differ only in capitalization, so Ingrid records them separately: "Techpool" is the connector that reaches mcp.techpool.tech, and "techpool" is the skill. Both appear under "What's included" on the plugin's marketplace page.